Priya runs operations at a logistics firm where Claude answers in Slack through Claude Tag. She wrote company-wide rules about tone, the warehouse workspace has its own notes, and now the returns channel wants guidance too. She worries that the channel's text will wipe out hers, so she has started pasting the company rules into every channel.

The copying is unnecessary. Claude Tag has three levels, called scopes: **Slack** (every connected workspace and channel), a workspace, and a single channel. Custom instructions, the standing guidance written on each scope, are concatenated in a fixed order: **Slack** first, then the workspace, then the channel. A channel's instructions add to what is set above it and do not replace it. Priya can keep the shared rules on the **Slack** page and put only the returns-specific guidance on the channel's page.